**Q: What are the exact clicks to replace the GitLab webhook on a plugin marketplace our organization syncs to claude.ai?**

Replacing the webhook issues a new token and retires the old one, which is what you need after losing the token:

1. In **Organization settings**, open the marketplace from **Marketplaces** and select **Configure webhook** beside **Sync automatically**.
2. Select **Remove webhook**. The dialog closes.
3. Select **Configure webhook** again, then **Enable webhook**. A new token appears in the dialog.
4. In the GitLab project, open **Settings > Webhooks**, delete the old webhook, and add a new one using the URL and token from the dialog.

Claude shows the token once, so finish step 4 before closing the dialog, and turn on **Push events** for the new webhook. GitLab configurations are in public beta.